# Reference: Visual Studio settings for the Zoom Meeting SDK for Windows

The Windows Meeting SDK skill in the Zoom plugin (a partner-built plugin in Anthropic's knowledge-work-plugins repository) configures a Visual Studio project with four settings. Three of them point into an `SDK` directory that sits in the app folder beside the `.cpp` file, the `.vcxproj` file and `config.json`. That directory has one subfolder for `x64` and one for `x86`, copied in with `xcopy /E /I`, and each contains `h` (header files), `lib` (`sdk.lib`) and `bin` (DLL files and dependencies). Each of the three folders is used by a different setting.

**Headers: `h`.** Under Project Properties → C/C++ → General → Additional Include Directories, the skill lists the SDK header folder and two vcpkg include folders, for jsoncpp and curl:

```
$(SolutionDir)SDK\$(PlatformTarget)\h
C:\vcpkg\packages\jsoncpp_x64-windows\include
C:\vcpkg\packages\curl_x64-windows\include
```

**Library folder: `lib`.** Linker → General → Additional Library Directories is set to:

```
$(SolutionDir)SDK\$(PlatformTarget)\lib
```

**Library name.** Linker → Input → Additional Dependencies gets one entry, `sdk.lib`.

**DLLs: `bin`.** A post-build event copies the SDK's DLLs to the build output:

```cmd
xcopy /Y /D "$(SolutionDir)SDK\$(PlatformTarget)\bin\*.*" "$(OutDir)"
```

With these settings in place, the skill's build step is short: open the solution in Visual Studio, select the x64 or x86 configuration, and press F5 to build and run.